**`docker pull` of the tunnel images succeeded with no warnings. Does that mean the signatures checked out?**

It tells you nothing about signatures, because Docker doesn't check them, and neither do Helm or Argo CD. Anthropic's release workflow signs three artifacts in each Claude Enterprise MCP tunnel release: the Helm chart, the proxy image, and the tunnel client image.

```
us-docker.pkg.dev/anthropic-public-registry/charts/tunnel
us-docker.pkg.dev/anthropic-public-registry/images/tunnel-gateway
us-docker.pkg.dev/anthropic-public-registry/images/tunnel-client
```

`tunnel-gateway` is the proxy. Verifying the signatures is your job, using cosign 3 or later with digests taken from the MCP tunnel releases page. Do it before each install and again before each upgrade, not just the first time.